**Q: My past updates mixed problems and requests together and nobody knew what I was asking for. How does the Operations plugin's status-report skill separate them?**

The template of the status-report skill in Anthropic's Operations plugin gives them separate tables. Risks and Issues records each risk or issue with its impact, the mitigation (what the team is doing about it) and an owner. Decisions Needed records each decision with its context (why it matters), a deadline and the author's recommended action.

```markdown
### Risks and Issues
| Risk/Issue | Impact | Mitigation | Owner |
|---|---|---|---|
| [Risk] | [Impact] | [What we're doing] | [Who] |

### Decisions Needed
| Decision | Context | Deadline | Recommended Action |
|---|---|---|---|
| [Decision] | [Why it matters] | [When] | [What I recommend] |
```

Risks and Issues comes first, with Decisions Needed directly after it.